**Suggesting a model family to an MCP client**

A partial name such as `claude` is enough for a Model Context Protocol (MCP) server to point the client toward a family of models, because the value is matched as a substring of model names. A server can list several suggestions, and they are evaluated in preference order. None of them binds the client, which keeps the final say on the model. These suggestions are the `hints` in the model preferences of sampling, the server-to-client completion feature deprecated in protocol version `2026-07-28`.